**`format: 'diff'` on a Claude Code mod's `Code` element**

`format: 'diff'` makes the `Code` element, which a Claude Code mod uses to draw source text in its interface, draw a diff. With this format, the `source` prop holds one or more unified diff hunks. The JavaScript sample below contains a single hunk that removes one line and adds another:

```javascript
Code({
  format: 'diff',
  source: '@@ -1,3 +1,3 @@\n # Mods\n-A mod is a plugin.\n+A mod is a plugin that runs code.\n Read on.',
})
```

In the VS Code extension, the same `source` appears as plain text with no diff shading.